CA revocation on an MCP tunnel in Claude Enterprise has no delay: any install that still uses the revoked certificate authority (CA) fails its requests immediately. The failures last until one of two things happens. Either an Owner adds the CA again, or you replace it. The first option has a firm limit, because a CA must never be added again if its private key could be exposed.